The Seats page of the Claude for government tenant admin portal won't let a tenant administrator cut an organization's allocation for a seat tier below the number of people already seated on that tier there. Such a save is rejected. The fix has an order: the organization's owners unassign people from the tier first, and the administrator reduces the allocation afterward.